It is a graduate's first week on a mobile team, and the repository she cloned has more folders than she expected. Her mentor is in meetings all day. She wants to know where the program starts and which files deserve her attention first.

Claude Code handles first-time onboarding in two steps. She runs `/init`, which scans the project and writes a `CLAUDE.md` file summarizing build commands, architecture and conventions. Then she asks for a tour in ordinary language:

```
> /init
> give me a tour of this codebase — where's the entry point, how is it structured, what should I read first
```

The second prompt produces a guided walkthrough of the project structure. Project context remains loaded for the rest of that session, so the questions she thinks of after the tour can go into the same conversation. Neither step needs any configuration.